Hannah, a research editor, needs growth, profitability and per-share numbers for a report on a consumer brand. She asks which of them she will have to work out herself from the analyst's spreadsheet.

A model that follows the income statement template of the initiating-coverage skill already displays them. The skill sits in the equity-research plugin of Anthropic's financial-services repository, and the template is in Step 4 of Task 2. Its ratio rows include year-over-year (YoY) revenue growth %, gross margin %, EBITDA margin %, EBIT margin %, tax rate % and net margin %, each placed under the line it describes.

The template closes with per-share data on two bases:

```
SHARES OUTSTANDING
Basic shares (M)
Diluted shares (M)

EARNINGS PER SHARE
Basic EPS
Diluted EPS
```

Share counts are in millions, and Hannah can quote either basic or diluted earnings per share (EPS).